Beyond designing and ordering merchandise, the Fourthwall plugin for Claude supports selling. Its Claude marketplace listing says users can sell their products online or run a campaign with Fourthwall. From within the chat, they can manage promotions, track orders and see what is selling, with no need to leave the conversation to do any of these three things.